The trade secret misappropriation template (DTSA / UTSA) in the claim-chart skill of Anthropic's claude-for-legal repository carries a jurisdiction caveat with three parts. The DTSA requires an interstate nexus. The UTSA is adopted in most states, but not in New York, which follows the common-law Restatement of Torts § 757 approach, or in Massachusetts, for which the template names MUTSA. Preemption of related common-law tort claims varies.